Ingrid manages the front office of a veterinary clinic. In a single morning her staff flagged an odd invoice email, a text claiming to come from the clinic's bank, and a web address that a supposed supplier sent over. She wants to know whether one add-on for Claude covers all three cases, and exactly which checks it includes.

The McAfee listing in the Claude marketplace, which offers scam detection inside Claude, provides three tools:

```
check_email_for_scam
check_text_for_scam
check_website_url
```

Going by the names, her three items line up with the three tools. The invoice email matches `check_email_for_scam`, the bank text matches `check_text_for_scam`, and the supplier's address matches `check_website_url`. McAfee's listing says that content shared this way gets instant analysis, an explanation of the risk and guidance on what to do next.